A graduate student writing about AI coding tools keeps reading that top models are running out of room on standard tests. She wants a concrete pair of numbers to show what that looks like.

Anthropic's article "How to evaluate new models" supplies one. On a subset of the public benchmark SWE-bench Pro, Anthropic reported, Claude Opus 5.5 solved 89.9% of tasks and Claude Fable 5.2 solved 93%. The article offers these figures as an example of saturation: advanced models are starting to saturate many benchmarks. It adds that such small gaps are sometimes due to infrastructure noise rather than performance, so margins alone can't tell the whole story. When she cites the figures, she should note that they cover a subset of SWE-bench Pro and that Anthropic is the one reporting them.